A small museum's only developer wants visitors who use an AI assistant to browse an interactive exhibit map served from her Model Context Protocol (MCP) server. She needs to decide what format to build it in.

Under MCP Apps as accepted in SEP-1865 (created 2025-11-21, Final), the answer is HTML, with the content type `text/html;profile=mcp-app`. The first version, or MVP, is HTML-only for five reasons. HTML is universally supported and well understood. It has the simplest security model, the standard iframe sandbox. It allows screenshots and previews to be generated, for example via html2canvas. It is sufficient for most observed use cases. It gives a clear baseline for future extensions.

She writes the map as HTML, declares it as a `ui://` resource and references it from her tool's metadata. Any changes made after finalization appear in the current specification.